About 15-30 minutes is Anthropic's estimate for building and testing a first working skill, a folder of instructions that teaches Claude how to handle a specific task or workflow. The figure assumes that the builder uses the skill-creator. It comes from the "Complete Guide to Building Skills for Claude," which says that a reader who finishes it will be able to produce a functional skill in one sitting.